The Foundation tier is the starting point of the three-tier framework in Anthropic's guide "Zero Trust for AI Agents". According to the guide, the floor of this tier has been raised in response to AI-accelerated offense. Four controls now count as entry requirements: short-lived tokens, cryptographically rooted identity, identity-based isolation, and automated first-pass triage. The guide states that these are no longer aspirations.